A standardized software development lifecycle now covers Garner Health's whole engineering organization, and the company's platform engineering manager credits Claude Code's auto mode, the classifier-based replacement for per-command approval, with making it possible. Earlier, managing permissions meant maintaining lists of approved commands by hand and seeing piped commands refused. That manager, Evan Magnussen, told Anthropic for its August 2026 article that employees "don't have to monitor their agents for hours on end anymore." Every session he runs uses auto mode, and the same holds for most of his colleagues.